`budget_tokens`, which sets the fixed thinking budget for extended thinking on the Claude API, has a minimum of 1,024. Any smaller number produces a 400 `invalid_request_error`:

```text
thinking.enabled.budget_tokens: Input should be greater than or equal to 1024
```

Setting `budget_tokens` to 1,024 or more clears the error, and exactly 1,024 satisfies the minimum.